**Naming a generated tool without colliding with an existing one**

An application that generates custom tools during a Claude Messages API conversation might produce a name already used by an Anthropic-defined tool. Sent by value under the `inline-tools-2026-09-15` beta header, that definition doesn't overwrite the existing tool, because the two differ in type. The request fails with a 400 error instead. Only the type difference matters here, so moving a tool to its newer version under its current name stays permitted. Error handlers can detect the collision by checking `error.details.error_code` for `tool_name_conflict`.